`/update` is a command in the Productivity plugin for Claude, the plugin that manages tasks, plans the day and builds memory of work context. Running `/update` does two things: it syncs tasks, and it refreshes Claude's memory from the person's current activity. It sits alongside `/memory-management`, the plugin's two-tier memory system.